An engineer writing onboarding notes for a parking app company needs one install line per team: the pricing team uses Go, the web team TypeScript, the kiosk team C#, and the analytics team Python. All of them will reach Claude through Amazon Bedrock.

The Anthropic client SDK supports Claude in Amazon Bedrock, which serves the Messages API on the `bedrock-mantle` endpoint, by way of a Bedrock-specific package or module in each language:

```bash
# Go
go get github.com/anthropics/anthropic-sdk-go/v2/bedrock
# TypeScript
npm install @anthropic-ai/bedrock-sdk
# C#
dotnet add package Anthropic.Bedrock
# Python
pip install -U "anthropic[bedrock]"
```

The notes should also list a prerequisite: the AWS account needs Amazon Bedrock model access enabled for the Claude models the teams intend to use.